A podcast host has an episode saved only as sound, with no picture, and wants the conversation in writing for the show notes. She has found a plugin with "video" in its name and assumes that it won't accept her recording.

The video-to-text component of Pagespool's Video to Text plugin for Claude covers her case. Its description says to use it "when somebody wants the words of a recording as text, from an attached or linked video or audio file," so an audio file qualifies, and she can either attach it or link to it. The component produces one of two outputs: a clean transcript with times and speakers, or subtitles in SRT format. For show notes, the transcript fits, since it marks who is talking and when. Subtitles come only if she asks for them.